**Q: We want a bot with no UI that joins Zoom meetings and gets at the raw media. A colleague says the Windows Meeting SDK is the one meant for that. Is he right?**

He is half right. According to the Zoom plugin's `build-zoom-meeting-sdk-app` skill, both the Windows and Linux versions of the Zoom Meeting SDK use C++ and offer raw media access. They differ in purpose. The skill describes the Linux SDK as the one for C++ headless bots, meaning bots that run without a UI, and the Windows SDK as the one for C++ desktop applications. For your bot, the skill's entry point is `linux/SKILL.md`, with more detail in `linux/linux.md`.